**What happens when Claude Code needs to understand unfamiliar code**

*Q: Say I ask Claude Code how our billing module handles refunds, and I haven't pasted in any code. How does it figure that out?*

It goes and looks. When Claude Code needs to understand something about a codebase, it uses a search tool to search through the code and then reads files on command. For your refunds question, that means searching the project for the relevant code and opening the files it needs in order to answer. The answer doesn't come from a prebuilt index or a vector database, because Claude Code uses neither of those for your codebase. It collects the context on the fly.